`--shutdown-drain-sec` is a flag for `claude self-hosted-runner orchestrator`, added in Claude Code 2.1.299 on October 14, 2026. It controls what happens when the orchestrator receives SIGTERM: polling stops, and the poll in flight and any running spawn hooks get up to the given number of seconds to finish.